Setting the timer is the last open item for a collector at a language-interpreter booking agency. It looks 4 hours back on every run, so the developer assumes that it should run once every 4 hours to avoid overlap. Alerts on security sign-offs would then arrive far too slowly.

The look-back window and the schedule are separate choices when reading Security posture activities from the Claude Platform Compliance API Activity Feed. The window stays fixed at 4 hours so that activities which become queryable late are caught. The frequency follows whatever the alerts in the security information and event management (SIEM) system need, for example every 5 minutes.

Overlap is the expected result: consecutive runs read many of the same activities. For that reason, deduplicating on `id` is required. The collector keeps a set of stored IDs and saves an activity only when its `id` is absent from that set.